**Q: Which documents does the k12-lesson-differentiation skill's `differentiation.json` list, and can one be wide format?**

The `documents` array in Anthropic's k12-lesson-differentiation skill has four entries. `teacher_plan` has audience `teacher`, while `worksheet_group_a`, `worksheet_group_b` and `worksheet_group_c` each have audience `student`. For a wide handout, a document may carry an orientation field:

```json
"orientation": "landscape"
```

Leaving the field out means portrait. Its effect depends on the output path: the Word renderer ignores it, whereas Design pages are laid out in landscape when it is set.